Jonas is leading a migration of an online shop that will take far more than one sitting. He has several browser-based coding sessions going at once and tracks them in a spreadsheet: which one handles checkout, which one handles search, and which should start next. Keeping that sheet accurate has become a job of its own.

Claude Code on the web, which runs in the browser at claude.ai/code with no local setup, has a feature for this case. For a longer body of work, Jonas can create a project and let Claude coordinate the parallel sessions for him, instead of doing the coordination by hand. Claude Code on the web works with a Claude subscription and is available on desktop browsers and in the Claude app for iOS and Android.